# AI Fluency for Scientists (beta): an overview

AI Fluency for Scientists is a course on Claude Academy, currently in beta. It is a structured program that teaches scientists to approach their work in an AI-fluent way. The course contains 40 lessons and takes about 3 hours in total, and finishing it earns no completion badge.

The intended learner is a working scientist in the life sciences. Bench researchers, computational researchers and clinical researchers are all included, and none of them needs prior experience with AI.

Lessons are short, between 2 and 7 minutes each. Most of them are hands-on exercises that the learner carries out in Claude.

The material is arranged in six sections, each with its own outcome:

| Section | What the learner has at the end |
|---|---|
| Lay the groundwork | An understanding of different approaches for collaborating with AI, and rules for what to share |
| Give AI the context and goals it needs | An AI that already knows their research, methods and goals, plus five experiments to try with it |
| Build good habits for working with AI | Seven habits that get better results from any AI tool, while the thinking and decisions stay with the scientist |
| Learn to work agentically | A tested skill that does part of their work the way they would, and an agent that reports on their field every week |
| Find the edge of Claude's evolving capabilities | A first-hand sense of how far AI can go today, and a more ambitious version of one of their own ideas |
| Set benchmarks for the progress that matters to you | Their own benchmark for judging new models |